**Remove**, in a server's row of the **Authorization servers** table, disconnects an OAuth 2.0 authorization server from Claude Tag once you confirm with **Remove server**. The table is on the **Federated agent access** page. Within about a minute, Claude stops using the connection in existing threads as well as new ones, and the connection is taken out of its bundle. Agent Proxy, which held the access token for Claude's requests, discards it with the connection. An access token that your server already issued still stays valid with your server until it expires.